Must the certificate authority (CA) key stay out of the deployment? That is the first question when arranging certificates for an MCP tunnel in Claude Enterprise. A yes means supplying your own server certificate, with a dedicated CA to create plus issuance and renewal to handle. Otherwise, ask whether the deployment is barred from having a setup token or access to `api.anthropic.com`. If so, create your own CA and accept its key in the deployment. When both answers are no, use a setup token, which likewise leaves the CA key in the deployment. Tell the Owner whether a setup token is needed.